A developer building a moderation system on the Claude API should look at how much content needs review before picking a model. When the volume makes the bill a worry, the better fit is a smaller model that is cost-effective to run. For screening user posts and comments under that kind of budget pressure, Anthropic's named example of such a model is Claude Haiku 5.5.